Samir's sales team starts cloud Cowork tasks from three places: the desktop app at the office, a browser at home, and phones on the road. He configured every laptop through device management, yet events from those tasks carry inconsistent content.

In Cowork monitoring (Team and Enterprise plans), the starting point decides which setting a cloud session follows. A session that runs in the cloud and starts from Claude Desktop follows the organization's **Content capture** checkboxes, plus the device's `otlpContentCapture` key only when Claude Desktop sends the key's list as the session starts. Without the list, it follows the checkboxes alone. A cloud session started on the web or in the mobile app follows only the checkboxes.

All three routes honor the checkboxes, so Samir saves a selection under **Monitoring** in **Organization settings > Data and privacy**, if his organization has them.